**When I list my batches, do I just get IDs, or is there enough detail to build a status table?**

You get much more than IDs. In the example response for List Message Batches on the Claude API (`GET /v1/messages/batches`, in the beta API reference), each entry of the `data` array carries an `id` such as `msgbatch_013Zva2CMHLNnXjNJJKqJ2EF`, a `type` of `"message_batch"`, and a `processing_status` such as `"in_progress"`. The entry also has a `request_counts` object and a `results_url`. Five timestamps round it out: `created_at`, `ended_at`, `expires_at`, `archived_at` and `cancel_initiated_at`, written in a form like `2024-08-20T18:37:24.100435Z`. A status table could take its columns from `id`, `processing_status` and `created_at` using the list response alone.